**Q: I've always treated structured outputs as a guarantee, so my parser has no branch for a schema mismatch. Does that still hold when I upgrade past the 5.5 models?**

Add the branch. On December 21, 2026, Anthropic introduced the stop reason `schema_enforcement_failed`. In rare cases on models later than Claude 5.5, a Claude API response that uses structured outputs or strict tool calls can end with it, and it means the output didn't match your schema. Two steps belong before the model switch: handle `schema_enforcement_failed` in your code, and update your SDK. Anthropic also pointed developers to its guidance on troubleshooting structured outputs and on nonstandard keywords. Remember that strict tool calls are affected as well as structured outputs.